Sometimes a user wants a community legal skill to go quiet for a while, or wants its hooks to stop firing, without deleting it. For skills installed through the Legal Builder Hub plugin in the Claude marketplace, this can be done while leaving the files in place. The request takes the form "disable [skill]", and the component of the plugin that handles it is the skill named disable.